**Just inherited admin duties for our Claude API organization. Which URLs should I bookmark for keeping an eye on limits?**

Bookmark two pages in the Claude Console. The Rate limits page, `platform.claude.com/spending/rate-limits`, tells you which usage tier the organization is on and what its current limits are. The Spend limits page, `platform.claude.com/spending/spend-limits`, covers money: it shows the monthly spend cap and lets you set a spend limit of your own. One caveat concerns the tier label. If the organization runs on Claude Platform on AWS or Claude Models on Google Cloud (Anthropic managed), the Rate limits page reads **Custom tier** whatever the organization's usage tier really is.